**Q: I stopped a long Claude Code dynamic workflow partway through. Can I open a fresh session tomorrow and carry on from where it left off?**

A: Not from a fresh session. A stopped dynamic workflow run is resumable only within the same session, and a new session starts the workflow fresh. A dynamic workflow is a JavaScript orchestration script that Claude writes and the Claude Code runtime executes in the background to coordinate subagents. If you want to keep the progress from a stopped run, resume it in the session that launched it. The script itself is written to a file under that session's directory in `~/.claude/projects/`, so you can still read, save and re-run the plan later, but a run in a new session begins from the start.